**Fewer choices when Azure hosts**

A property manager's tenant-support bot runs on Microsoft Foundry (hosted on Azure). Repair threads stretch across many messages, and the developer wants them summarized while tenants keep typing. A colleague on a different Foundry setup recommends Claude Opus 5.6.

Background compaction is the fitting feature: it writes a summary during the conversation and then replaces the messages it covered. It's available in beta through the Messages API with the header `compact-2026-09-04`. The hosting type changes the options, however. With Azure hosting, just seven models support it:

- Claude Opus 5.5, Claude Opus 5 and Claude Opus 4.8
- Claude Sonnet 5.6, Claude Sonnet 5.5 and Claude Sonnet 5
- Claude Haiku 5.5

The colleague's suggestion belongs to the longer list for Microsoft Foundry (hosted on Anthropic), which includes Claude Opus 5.6 along with Fable and Mythos models. This developer could pick Claude Opus 5.5 instead.